Because the environment key opens every session in an environment, a production session container on a self-hosted Claude Managed Agents server isn't given it. Code that expects `ANTHROPIC_ENVIRONMENT_KEY` inside that container therefore needs changes, since the container holds only its work item's secret. This affects the samples in the guide "Run the SDK worker inside the sandbox", which read the environment key and can't be used as they are.